**Q: I've built plenty of OIDC integrations. Can my MCP client support only OpenID Connect Discovery and skip the other format?**

A: No. In Model Context Protocol (MCP) authorization over HTTP-based transports, the client picks an authorization server, the service that authenticates users and issues tokens, and fetches its metadata. That metadata can be at either of two kinds of URL: an OAuth 2.0 Authorization Server Metadata URL (RFC 8414) or an OpenID Connect Discovery URL.

MCP clients must support both. The sequence isn't your choice either: clients must try the URLs in the order that the MCP specification defines. The document you get back describes the server's endpoints and capabilities, with fields such as `issuer`, `authorization_endpoint` and `token_endpoint`.